# Questions and answers about MCP's SEP-1686 (Tasks)

**Is SEP-1686 the current definition of tasks in the Model Context Protocol (MCP)?**
No. The proposal was created 2025-10-20 and has reached Final status, and it is preserved as a historical record of the experimental tasks feature shipped in the `2025-11-25` specification. Changes made to the protocol afterward are not reflected in it, and the current specification holds the authoritative requirements.

**Where do tasks live in the draft MCP specification?**
They move out of the core protocol and into an extension named `io.modelcontextprotocol/tasks`, covered by SEP-2663.

**Under SEP-1686, what happens when task metadata reaches a receiver with no task support?**
The receiver, meaning the party handling the request, ignores that metadata. It never sends `notifications/tasks/created`, the message that announces a new task, so the requestor that sent the request can fall back to waiting for the ordinary response.

**How does a requestor see more than one task under SEP-1686?**
It sends `tasks/list`, which supports pagination through an optional `cursor` param. The proposal's example response looks like this:

```json
{
  "jsonrpc": "2.0",
  "id": 5,
  "result": {
    "tasks": [
      {
        "taskId": "786512e2-9e0d-44bd-8f29-789f320fe840",
        "status": "working",
        "keepAlive": 30000,
        "pollFrequency": 5000
      },
      {
        "taskId": "abc123-def456-ghi789",
        "status": "completed",
        "keepAlive": 60000
      }
    ],
    "nextCursor": "next-page-cursor"
  }
}
```

Both entries in the `tasks` array have `taskId`, `status` and `keepAlive`. Only the `working` task carries `pollFrequency`, and `nextCursor` appears beside the array.